Endpoint management, application security testing, and data and analytics were the first functions where HCLSoftware planned to embed Claude after becoming an Anthropic independent software vendor (ISV) partner. When the Anthropic–HCLTech partnership was announced on October 21, 2026, the products named for those functions were, in the same order, HCL BigFix, HCL AppScan, and the Actian AI analyst.